Email is the primary identifier Claude uses to match a single sign-on (SSO) login to a provisioned seat. The address that SCIM provisioning sent when the seat was created and the address asserted at login over SAML or OIDC must match as exact strings. Ping Identity's PingOne and PingFederate have layered attribute configuration, so SCIM and SSO can end up reading different user attributes, and when they do the person is blocked from access. This affects Claude Enterprise plans and Console organizations that use SCIM provisioning.